# `tunnel.connectTokenSecret` or `tunnel.tokenVersion`? Comparing two Helm values for Claude Enterprise MCP tunnels

Replacing the connect token of a Claude Enterprise MCP tunnel (the credential read by the tunnel client) has two Helm procedures and one for Docker Compose. The Helm pair differ in who writes the Kubernetes Secret, and each edits a different value. Teams on Argo CD, `kubectl apply` or Kustomize use these Helm instructions too, wherever their tool has none of its own.

| | You create the Secret | A secrets tool writes the Secret |
|---|---|---|
| Secret for the new token | A new one | The existing one |
| Value to edit | `tunnel.connectTokenSecret` | `tunnel.tokenVersion` |
| What to set | The new Secret's name | Any new value |
| Before editing | Record the current name | Confirm that the Secret holds the new token |
| Effect once applied | Pods read from the newly named Secret | Pods restart |

`tunnel.connectTokenSecret` names the Secret that the install takes its token from. With a secrets tool the Secret is kept, so that name stays as it is, and changing `tunnel.tokenVersion` supplies the restart that picks up the new token.

Both columns end with the same wait: no old pod may be left, and each new pod must be Ready. On these pods, Ready indicates a connection to Anthropic.

The self-managed column also has a way back. Suppose you pointed the install at a new Secret and its pods don't reach Ready. Keep the old token, restore the name you recorded, and apply that change.